A physiotherapist runs a clinic website with long articles on knee and shoulder recovery. Patients tell him they now ask chat assistants for advice, and he has no idea whether those assistants can even read his articles, let alone point people to them.

Atlan's "AEO Skills: AI Visibility Audit and Reports" plugin, in the Claude marketplace, is built for this question. It runs an AEO (answer engine optimization) audit of the user's own website. The audit shows whether ChatGPT, Claude, Perplexity, Gemini and Google AI Overviews can reach and read the pages, whether they cite the site or name the brand, and what to improve for readers. For the physiotherapist, that covers three separate things: access to his articles, mentions of his clinic, and changes that would serve his patients better.